A developer whose Messages API stream was stopped by a safety classifier may want the Claude API itself to retry the request on a different model and keep sending events on the same open stream. That in-API retry is called server-side fallback, and Claude Haiku 5.5 doesn't offer it. The other retry mechanism, client-side fallback, runs in the SDK, but for Claude Haiku 5.5 it covers only some of the refusals in a stream.